Every alert that Anthropic sends to a crop-monitoring startup is inserted into a database table with an auto-incrementing key. The monthly report, built from row counts, shows more encryption key failures than anyone remembers, and some rows look like copies.

They probably are copies. With organization webhooks, a beta feature of the Claude API, an endpoint might receive the same event more than once. Each repeat keeps the same event `id`, and that value also arrives in the `webhook-id` header. The startup can store it in a column with a unique constraint and skip any insert that collides. The handler still verifies the signature before trusting the event, and it still returns a `2xx` status within 5 seconds for a repeat, because any other response counts as a failed attempt.